**Q: My agent crashed mid-stream on mangled tool arguments and I have no ID to reply to. What do I add to `messages` before trying again?**

Add nothing. With `eager_input_streaming` enabled on a tool, the Anthropic Python SDK raises `ValueError` while you iterate the stream if the tool JSON cannot be parsed at all. That happens before the `tool_use` block completes, so there is no `tool_use_id`, and an error `tool_result` has nothing to refer to. Re-send the same request with `messages` unchanged, up to a fixed cap:

```python
json_retries = 0
while True:
    try:
        with client.messages.stream(
            model="claude-opus-5-6", max_tokens=64000,
            tools=tools, messages=messages,
        ) as stream:
            for event in stream:
                ...
            response = stream.get_final_message()
        json_retries = 0
    except ValueError:
        json_retries += 1
        if json_retries > 2:
            raise
        continue
    ...  # handle response
```

The `try` must wrap the stream iteration, because that is where the exception comes from.